**Three colored labels to create before the first run**

Before the first run of a new deployment, the target GitHub repository needs three labels, one yellow, one green and one red. The requirement comes from the new-fork checklist of the Long-Horizon Coding Agent demo, an archived Anthropic project from AWS re:Invent 2025 that turns GitHub issues into full-stack applications. The red label is named `tests-failed`, the green one is `agent-complete`, and the yellow one is `agent-building`.